**Posting text to a Zoom channel as a user**

Sending a line of text to a Zoom Team Chat channel takes three things: an access token, the text and the channel's ID. The text goes in the JSON field `message`, the ID goes in `to_channel`, and the token is sent as a bearer token in the `Authorization` header. According to the Zoom plugin's build-zoom-team-chat-app skill (in Anthropic's knowledge-work-plugins repository), all of this is POSTed to the Team Chat API endpoint `https://api.zoom.us/v2/chat/users/me/messages`.

```javascript
await fetch('https://api.zoom.us/v2/chat/users/me/messages', {
  method: 'POST',
  headers: { 'Authorization': `Bearer ${token}` },
  body: JSON.stringify({
    message: 'Hello from CI/CD pipeline!',
    to_channel: 'CHANNEL_ID'
  })
});
```